**DevTools port exposure over loopback**

A DevTools port lists a browser's open tabs along with the address that controls each tab. In a deployment of Claude's browser toolset (beta, Python and TypeScript SDKs), a page may be able to reach that port if it listens on loopback inside the browser's container. This happens when the only network rules are enforced outside the container, as a cloud firewall or a Kubernetes NetworkPolicy is. Such rules don't see in-container loopback, so anything else listening there is reachable from the page too.